# Decision guide: credential and endpoint keys for Claude Desktop third-party deployments

These cases apply to third-party (3P) deployments of Claude Desktop, where a managed configuration selects the inference provider. Each names the release that introduced the behavior.

**Users should sign in as themselves, on a gateway or Bedrock.** Pick `inferenceCredentialKind: "external-idp"`, added in v2.7032.0 (2026-09-22). The organization's OpenID Connect identity provider handles sign-in, set up with `inferenceIdpOidc` and `inferenceIdpAuthFlow`. The system browser is the default flow and the OS Microsoft Entra broker is the other. The resulting token travels as the Bearer credential with every inference request.

**A gateway already uses `"interactive"` sign-in.** Nothing forces a change. `inferenceCredentialKind: "interactive"`, `inferenceGatewayOidc` and `inferenceGatewayOidcAuthFlow` work only for gateways and were deprecated in v2.7032.0, but they still function and have no end date.

**Credentials come from a helper executable, and the fleet mixes operating systems.** Set `inferenceCredentialHelperWindows`, added in v2.2553.0 (2026-09-17), to the helper's absolute path on Windows. Windows devices use it in place of `inferenceCredentialHelper`, so a single configuration covers Windows as well as macOS or Linux.

**The provider is Azure AI Foundry.** Consider how `inferenceFoundryResource`, the required resource name, reaches the device. From v2.2553.0, a value served by a bootstrap URL that the user entered personally, in Settings or a local configuration file, waits for that user's approval. The app quits if the user declines, and each such install prompts once after updating. No prompt appears when device management delivers the value, when device management set the bootstrap URL, or when `trustBootstrapDelivery: true` covers that URL.